When a workflow run is paused at the session's budget in the Claude Managed Agents beta, the run goes idle and the session's stream says so with `workflow_run.status_idle`. The budget is an example of a cause, and the event stands for a paused run in general. A dashboard that marks runs as paused has one gap to handle, because pauses after an interrupt might happen without this event. Like the other `workflow_run.*` types, it belongs to sessions whose agent has dynamic workflows enabled and carries `workflow_run_id`.